**I believe the Zoom Video SDK for Web can list both supported and unsupported features for the current browser. Is that so?**

Yes, through `ZoomVideo.checkFeatureRequirements()`. This static method checks feature support and returns a `SupportFeatures` object. As the Zoom plugin for Claude's API reference shows it:

```typescript
interface SupportFeatures {
  platform: string;           // Browser/platform info
  supportFeatures: string[];  // Supported features
  unSupportFeatures: string[]; // Unsupported features
}
```

You get a `platform` string describing the browser or platform, plus two string arrays: `supportFeatures` for what is supported and `unSupportFeatures` for what is not. Watch the spelling of the second array, which has a lowercase `un` followed by a capital `S`.